**`.resolves` and `.rejects` in Claude Code mod tests**

`.resolves` and `.rejects` let `expect`, from the `claude-code/testing` kit, check the outcome of a promise in a TypeScript test for a Claude Code mod. Either one goes immediately after `expect(...)` and before the assertion, and the whole line must be awaited. The assertion then applies to what the promise settles with. This line checks that `promise` rejects:

```typescript
await expect(promise).rejects.toThrow()
```